To tell whether a given Claude Messages API request paid for a new summary, check for an entry of type `compaction` in its per-iteration usage. The array's mere presence proves nothing: with the threshold compaction beta (`compact-2026-01-12`) on, all responses carry `usage.iterations`. A request that only re-applies a `compaction` block from an earlier turn gets no such entry and incurs no further compaction cost, so its top-level `input_tokens` and `output_tokens` can be trusted.